**Worked example: adding `offline_access` to a Linked billing connection**

A developer uses Linked billing, a beta feature of Claude Platform OAuth apps, to bill Claude API requests to a customer's Claude organization. The customer's organization is linked to one of the developer's user profiles through a connection with the single scope `billing:attribution`. Any further approval for this profile counts as approving again, and the code exchange, where the back end redeems the approval code, acts according to the old and new scopes.

**Monday: same scope.** The developer sends the customer to approve `billing:attribution` a second time. The exchange returns an unchanged connection ID and a new access token. The developer saves the token.

**Wednesday: wider scopes.** The developer asks the customer to approve `billing:attribution offline_access`. Because these scopes differ from the connection's, the exchange is one that replaces the connection. It fails with a 5xx response. The developer cannot assume that Monday's connection survived, since it might have ended before the failure. Requests billed to this customer are refused, and they will be until another exchange succeeds.

**Recovery, first step.** The developer sends the customer to approve once more with the new scopes, `billing:attribution offline_access`.

**Recovery, second step.** Two outcomes are possible. A successful exchange returns a connection ID and OAuth tokens, which the developer stores. An `invalid_grant` response means that the developer must unlink the customer and have them link again. In this example the exchange returns `invalid_grant`, so the developer unlinks the customer, the customer links again, and the developer stores what that exchange returns.